**`client.messages.batches.retrieve` and the Console batches page**

`client.messages.batches.retrieve(batch_id)` is the Python SDK call for the retrieval endpoint of the Claude Message Batches API, listed in the API reference as `messages/batches/retrieve`. It lets a program monitor the state of a Message Batch, a set of Messages requests processed asynchronously. The Console offers a second way to follow the same batch, at https://platform.claude.com/workspaces/default/messages/batches.

```python
import anthropic

client = anthropic.Anthropic()
batch = client.messages.batches.retrieve("msgbatch_01HkcTjaV5uDC8jWR4ZsDV8d")
print(batch.processing_status)
```